When a developer wants to see the versions of one agent in the Claude Platform's beta Bedrock API, the request is `GET /anthropic/v1/agents/{agent_id}/versions`, which is named List Agent Versions. When the goal is instead to archive that agent, the method changes to `POST` and the last path segment changes to `archive`, giving `POST /anthropic/v1/agents/{agent_id}/archive`, the operation called Archive Agent.